# Three cases in private offer timing on Claude Platform on AWS

One rule governs discounts on Claude Platform on AWS, the Anthropic-operated Claude API platform billed through AWS Marketplace: a private offer's discount starts when the offer is accepted. Usage from before acceptance is never discounted retroactively.

**Case 1: a company with an Amazon Bedrock private offer.** Its engineers want to sign up today. The first step is a conversation with the Anthropic or AWS account representative, held before sign-up, so that the discount covers the very first request.

**Case 2: a company with a private offer from Anthropic, partway through sign-up.** The administrator has agreed to Anthropic's End User License Agreement, the AWS Privacy Notice and the AWS Customer Agreement and clicked **Continue**. AWS handles the Marketplace subscription. The **Sign-up in progress** page should stay open for the few minutes until it redirects automatically. The Console looks up the offer and prompts the administrator to accept it in AWS Marketplace. Requests sent before that acceptance don't receive the discount.

**Case 3: a company migrating from a first-party Claude API organization, with a private offer as part of the move.** Sign-up should be completed before the offer is accepted. Nothing forces traffic onto the new organization in the meantime, because the old and new organizations can serve requests in parallel and workloads can shift gradually. The company can keep production on the existing organization, which retains its current billing, and begin moving workloads once the offer is accepted. Only usage in the new organization is billed through AWS Marketplace.